Before his team installs anything new, the operations lead at a three-person consultancy likes to know who built it and whether anyone has confirmed who that builder is. A colleague has asked to add a Quora advertising tool to Claude. He looks up Quora Ads Optimizer - Automations.app in the Claude marketplace and finds that it is made by Automations.app and carries the Verified developer tier. The listing explains what the label means: "Verified plugins come from developers whose identity Anthropic has verified." That answers his question about the developer's identity. He also notes the two categories under which the plugin is listed, Marketing and APIs, so that he can record them in the team's list of tools.